A gateway operator that sells Claude API access to other companies can't rely on defaults when it creates a user profile for one of those buyers. A create request that says nothing about the type of access produces an `application` user profile, the kind meant for end customers who use your product. For a company buying API access, the request to `POST /v1/user_profiles` has to state the non-default value explicitly by setting `access_type` to `passthrough`.